Batch processing and fast mode are Claude Platform features that trade price and speed in opposite ways. Batch processing handles many Messages API requests asynchronously in a single batch and charges half the standard price. Fast mode costs more, at premium pricing, and produces up to 2.5 times more output tokens per second. Fast mode is limited to supported models.